plugin-dev is an official Claude Code plugin that supplies six skills for plugin development. skill-development is for creating new skills with proper structure, hook-development for building hooks for automation, and command-development for creating slash commands. agent-development covers building specialized subagents, mcp-integration covers integrating MCP servers into plugins, and plugin-structure covers understanding plugin architecture. The skills reference of the claude-automation-recommender skill, in the claude-code-setup plugin, lists all six.